Month-end for a fund accountant means late nights matching the books against other records, hunting down why two balances differ, and typing explanations for every number that moved. He has built a tangle of spreadsheet formulas to cope and wonders whether Claude has anything suited to back-office work.

It does: the fund administration plugin, one of the add-ons in Anthropic's open-source financial services plugins. It reconciles the general ledger and traces breaks, the mismatches that a reconciliation turns up. It prepares accruals and roll-forwards, writes variance commentary and ties out NAV (net asset value). The plugin becomes available once the Financial Services marketplace is added to Claude. He adds the financial analysis core plugin first, because the other plugins use its shared tools and data connectors, and then adds fund administration. Its output should be reviewed by qualified professionals before use in decision-making.